**Q: We have no numbers on how big our user groups are. I figured the synthesize-research skill requires a size for every persona, so would that stop it?**

It would not. In the synthesize-research skill from Anthropic's product-management plugin, the size estimate is included only if data is available. The other elements listed for each user segment or persona are its name and description, its key characteristics and behaviors, and its unique needs and pain points. Claude can cover those three without sizing data. The whole User Segments / Personas part of the synthesis has a condition of its own: it applies if the research reveals distinct user segments.